**Tool Use blocks under Programmatic Tool Calling**

A Tool Use block is the entry in a Claude API response that records one tool call. Programmatic Tool Calling (PTC) lets Claude write code that calls tools inside the Code Execution environment, and those calls still surface as Tool Use blocks. In the Claude Cookbook's Python PTC example, published November 24, 2025 and run on `claude-sonnet-4-6`, every call made by Claude's code had its own block carrying a `toolu_` ID, the tool name and the JSON input. The cookbook's visualizer showed the caller of each one as "code execution environment".

```
Tool Use: get_custom_budget
ID: toolu_01EaaJ3SikeniibPsEdAqXo8
Caller: code execution environment
Input: {"user_id": "ENG003"}
```